Prompts like "Find customers who haven't made a purchase in 90 days" or "What's our total revenue this month?" let you query a database from Claude Code in natural language once DBHub, a database server for the Model Context Protocol (MCP), is connected. Before asking, verify that the server came up. If you added DBHub as `db`, a checkmark on the `db` row is the sign that it started, and the list containing that row is opened with `/mcp`.